Storing a prefix in Claude's prompt cache costs more than sending it uncached, and the premium depends on how long the entry lives. An entry with a 5-minute time to live (TTL) is billed at 1.25× the base input price, and one with a 1-hour TTL at 2×. This charge is the cache write cost. The 1-hour option survives the pauses in bursty traffic, but it takes more cache reads to earn back its doubled write price.